Clutter in the `/memories` directory can be addressed through prompting. A developer who sees messy memory files can add a note asking Claude to keep the contents up-to-date, coherent and organized, to rename or delete files that have stopped being relevant, and to hold off on new files unless they are necessary. This note is only a reinforcement for when the problem persists, because the instruction to stay organized is already part of the Claude API memory tool's description.